A sales team froze its outreach agent, but the CRM gained three records afterward. The session history says the calls that would have created them were interrupted.

On a self-hosted Claude Managed Agents server, the history isn't the final word on outside tools. MCP tool calls and custom tool calls that were already sent can finish despite being shown as interrupted. The team's own application can also start a custom tool call even when the agent's status is `paused`. The fix is to stop the application and check the tool's own records, here the CRM's log.

Two related activities can also continue after a pause. MCP tool listings can retry, and web searches and fetches can run without appearing in the history at all. For these, too, the tool's own records are the place to check.